**Q: I wanted to make Strategic Fit Analysis pop with a left-border accent in the S&P Global Corp Dev tear sheet. That's the intended styling, isn't it?**

No, left-border accents are forbidden there. The Corporate Development (Corp Dev) template of the S&P Global plugin's tear-sheet skill says not to apply them because they render inconsistently in docx-js. It does treat Strategic Fit Analysis as the centerpiece, and distinguishes it another way: text is bumped to 9.5pt (size: 19), slightly larger than standard body text, so that it looks like the most important content on the page. Bullets use the standard indented block style from the global style config, with a 360 DXA left indent.